Working with Claude on Linux without keeping a browser tab or a terminal as the interface is the purpose that Anthropic gave for a beta it announced on June 30, 2026. The alternative is a separate desktop application that holds chat, Claude Cowork, and Claude Code and runs on Ubuntu and Debian. That application is Claude Desktop for Linux.